# Briefing: what an organization's plugins can do around sec-default

**Background.** Claude Code orders plugin hooks in tiers: the organization's `prepend`, then the user tier for plugins a person installs, then the organization's `append`. The sec-default mod guards the organization's controls against the user tier, often by continuing straight to `append`. An organization's own plugins are treated differently.

**Allowing over a deny rule.** When a `tool.check` verdict may have been rewritten, sec-default runs the dispatch a second time without the user tier. An organization's plugin, prepended or appended, or a built-in takes part in both runs, so its allow over a deny rule stands. A prepended plugin that loosens is what triggers the second run, and its hooks run twice on that call.

**Asking.** The engine, never the hook, names the asking plugin in `plugin`, and no classifier's allow settles such an ask. A plugin named in the run past the user tier is a built-in or the organization's, so a person's plugin can neither allow nor reword its ask.

**Reopening an event.** A plugin seated above sec-default in `prepend` can call `next.to(e, "user")`. sec-default is then a peer below that hook and is skipped. A plugin seated below it reopens nothing, because the floor at `append` wins.

**Caution on width.** A reopen covers the opener's hooks that spell `next.to(e, "user")`, by pattern: the host reads their matcher and door over the dispatch as raised. Conditions inside a hook go unchecked, so a mod sharing the hooks worker can cause the reopen even if the branch was not taken. If a member above rewrites the argument into such a matcher, the call fails in the opener's hook, and the hop and its rewrite continue with the guard in place. Past 65,536 characters a RegExp is not read and the reopen is refused.